Async tools on the Claude API let an application answer a tool call with `status: "running"`, and that answer exempts the call from tool result clearing. The `clear_tool_uses_20250919` strategy (context editing, beta) never clears such a call. It never clears the call's results either, including after the call has ended, so those tokens remain in the prompt. The call is also left out of the count for `keep` and for a `trigger` expressed in `tool_uses`.